Anthropic's article "Building agents: When to fold subagents into your main agent loop" advises teams that go the multi-agent route to start with the simplest pattern that could work, such as generator-verifier or orchestrator-subagent. It recommends dividing work by context: each subagent gets a piece that needs little from the rest of the system and hands back a compact result. Good candidates are independent research paths, separate components with clean interfaces and black-box verification. Agents split by problem type instead play a "telephone game," with each handoff degrading fidelity.